**If Claude Cowork writes the first draft, what's left that's hard for a marketer?**

Judgment, according to Joe Stych, Zapier's Head of Product Marketing. In Anthropic's Q&A with Zapier he gave three examples: knowing when a line sounds wrong, catching a bad metric before it ships, and noticing when messaging drifts from what the product actually does. His own review process for homepage concepting is to look at the output, give directional edits, and let Claude Cowork regenerate. He called that approach "lightweight but deliberate."